**What the posture answers control in `demand-draft`**

In the `demand-draft` skill of Anthropic's litigation-legal plugin (claude-for-legal repository), the user answers posture questions about tone, response window, marking and signer for the specific matter. Those answers then drive five features of the demand letter: the verb choice that conveys tone, the consequence language, the `Without prejudice` header or its absence, the signature block, and the compliance deadline. The skill treats all of these as matter-level and does not let a practice-level default decide them.